**Keeping unvalidated XML out of the finished document**

To keep XML that failed its check from being packed into a .docx, an Agent Skill on Claude Platform can put an explicit stop ahead of the rebuild. The sample document editing workflow ends with these steps, which follow the XML edits and the validation script:

```markdown
4. **Only proceed when validation passes**
5. Rebuild: `python ooxml/scripts/pack.py unpacked_dir/ output.docx`
6. Test the output document
```

Step 4 is the gate, set in bold. The rebuild with `pack.py` sits behind it, and the instructions still have Claude test `output.docx` afterward.